Every call from a moving company's quote bot passes through a home-made wrapper that appends a line to a text file. New scripts keep skipping the wrapper, so the file has holes. The bot runs on Claude Platform on AWS.

AWS CloudTrail, the AWS logging service configured in the company's own account, fits better because it can capture all requests that go through the AWS gateway, whichever script sent them. Inference calls count as Data events, so the developer has to configure data event logging explicitly, at additional CloudTrail charges.

CloudTrail has one blind spot. Claude Console requests that reach Anthropic directly never cross the gateway, so it can't capture them. Examples are requests from Console pages marked **No** under **Through AWS gateway** in the list of available pages. A missing entry for such a page is expected.